**I uploaded a zip for marketplace validation and the report came back with a `commit_sha`. How does it know, and can I trust it?**

Treat it as unconfirmed. In a validation report from the Plugins API for Claude Enterprise, `commit_sha` is the commit that was validated. For an archive downloaded from a Git host and sent to `validate_archive`, the value is whatever commit the host recorded in the ZIP file's comment field, if there is one, and the API does not verify it.

You'll also notice that `ref` is `null` for your upload. That field names the branch that was read, and it is `null` in three cases: for an archive, for a validation against a commit SHA, and when no branch was named and the default branch was read.